`MCP Tunnel CA` is the common name on the certificate authority (CA) that you generate for the "Your own CA" option of a Claude Enterprise MCP tunnel. The CA has an EC key on the secp384r1 curve, a SHA-384 signature, and 1825 days of validity. With OpenSSL 3 in bash or zsh, run this in a new, empty directory to write `ca.key` and `ca.crt`:

```bash
(umask 077; openssl req -x509 -newkey ec -pkeyopt ec_paramgen_curve:secp384r1 \
  -pkeyopt ec_param_enc:named_curve -nodes -sha384 -days 1825 -keyout ca.key -out ca.crt \
  -config <(printf '%s\n' '[req]' prompt=no distinguished_name=dn x509_extensions=ca \
    '[dn]' 'CN=MCP Tunnel CA' '[ca]' basicConstraints=critical,CA:TRUE,pathlen:0 \
    keyUsage=critical,keyCertSign,cRLSign subjectKeyIdentifier=hash))
```

Use this CA for one tunnel only.